**Q: Our Claude Enterprise plugin needs to reach our ticketing system, run a small terminal utility we wrote, and offload log summarizing to a sub-assistant. Is that three plugins?**

One plugin can cover all of it, because a plugin holds any combination of components. For the ticketing system, include an MCP server: a Model Context Protocol connection from Claude to the tools and data in another system. For the terminal utility, include a CLI, which is a command-line program that the plugin lets Claude run. For the summarizing work, include an agent, a helper assistant that has its own instructions and to which Claude can hand part of a task. Skills, commands and hooks are the other three component types available in the same package.